**Q: I'm new to this. Once my RNA and ATAC objects are cleaned up, how do they actually get into the model and trained?**

The `analyze_multiome` pipeline in the MultiVI reference of the scvi-tools skill (bio-research plugin, anthropics/knowledge-work-plugins) combines both AnnData objects into one MuData container, registers it with scvi-tools, and then trains:

```python
mdata = md.MuData({"rna": adata_rna, "atac": adata_atac})

scvi.model.MULTIVI.setup_mudata(
    mdata,
    rna_layer="counts",
    atac_layer="counts",
    batch_key=batch_key,
    modalities={"rna_layer": "rna", "batch_key": "rna", "atac_layer": "atac"}
)

model = scvi.model.MULTIVI(mdata, n_latent=n_latent)
model.train(max_epochs=max_epochs, early_stopping=True)
```

Both modalities are read from their `counts` layer. The `modalities` dictionary maps the RNA layer and the batch key to `"rna"` and the ATAC layer to `"atac"`. Training uses early stopping, and the function's defaults are `n_latent=20` and `max_epochs=300`.